A C# developer at an events agency has been handed a compiled C++/CLI wrapper around a native video library. She doesn't write C++ and only wants to know how to release the object properly when her form is done with it.

The UI Integration Guide for Zoom Video SDK Windows, in the Zoom plugin of anthropics/knowledge-work-plugins, shows two ways. The first calls `Dispose()` explicitly in a `finally` block, which runs the C++/CLI destructor:

```csharp
var wrapper = new ManagedWrapper();
try {
    wrapper.Initialize();
    // use wrapper...
} finally {
    wrapper.Dispose();  // Calls ~ManagedWrapper()
}
```

The second, which the guide prefers, is a `using` statement that calls `Dispose()` automatically at the end of the block:

```csharp
using (var wrapper = new ManagedWrapper()) {
    wrapper.Initialize();
    // use wrapper...
}  // Dispose() called automatically
```

Either route reaches `~ManagedWrapper()`, which frees the native resources that the wrapper holds.